**Agent Proxy and deny-by-default networking in Claude Tag**

Agent Proxy filters outbound requests that pass through it from a Claude Tag channel session, where network access is deny-by-default. A host is reachable through it when one of these allows it:

* A connector or an allowed domain that applies to the channel
* The network access setting of the environment that the scope's sessions run on

Anything else is blocked. As a result, Claude in a Slack channel may say that a host isn't allowed, that a network request was blocked, or that it can't fetch a page, even when the request was ordinary HTTP.